**I'm making a toy app where people snap a plant and Claude describes it. What's the whole flow with the Files API in Python?**

There are two calls. First upload the picture, passing a `(filename, content, content_type)` tuple. Then send a Messages API request whose user message pairs your question with an `image` block pointing at the returned ID:

```python
image_file = client.files.upload(
    file=("photo.png", open("photo.png", "rb"), "image/png"),
)

response = client.messages.create(
    model="claude-opus-5-6",
    max_tokens=16000,
    messages=[{
        "role": "user",
        "content": [
            {"type": "text", "text": "Describe this plant."},
            {"type": "image", "source": {"type": "file", "file_id": image_file.id}}
        ]
    }],
)
```

Here `client` is `anthropic.Anthropic()`. The upload is free, while the image content used in the message is billed as input tokens. You need SDK 0.124.0 or later and no beta header, and the Files API isn't offered on Amazon Bedrock or Google Vertex AI.